Just two pieces of automation run in the public repository where Anthropic's DevRel team shares Claude Code setups, skills and demos: the CLA check, and Dependabot, whose job is keeping the pinned GitHub Actions up to date. Publishing entries is not automated at all, whether by webhook, scheduled task, bot or CI job, and CI is limited to checking. The repository that works this way is anthropics/claude-code-playground.